Approving members' connector requests through an API requires a Claude Enterprise organization without HIPAA readiness enabled. An organization on Claude Platform (Claude Console) is excluded, as is any organization with HIPAA readiness turned on. These limits belong to the beta Connectors API as a whole, so they also govern its Approve Connector Request endpoint, `POST /v1/organizations/connector_requests/{directory_connector_id}/approve`.